`@JsonClassDescription` and `@JsonPropertyDescription` annotate the input class of a runnable tool in the Claude Java SDK: the first goes on the class and the second on its fields. `BetaRunnableTool.of` pairs that class with a lambda that does the work. The tool reaches the beta tool runner through `.addTool(...)` on `MessageCreateParams`, and the `BetaToolRunner` that comes back is iterated message by message.

```java
@JsonClassDescription("Search documents for relevant information")
static class SearchDocuments {
    @JsonPropertyDescription("Search query")
    public String query;
}

BetaRunnableTool searchDocuments = BetaRunnableTool.of(SearchDocuments.class, input ->
    BetaToolResultBlockParam.Content.ofString("Found 3 documents matching: " + input.query));

void main() {
    AnthropicClient client = AnthropicOkHttpClient.fromEnv();

    BetaToolRunner runner = client.beta()
        .messages()
        .toolRunner(MessageCreateParams.builder()
            .model(Model.CLAUDE_OPUS_5_6)
            .maxTokens(1024)
            .addUserMessage("Search for information about the climate of San Francisco")
            .addTool(searchDocuments)
            .build());

    for (BetaMessage message : runner) {
        IO.println(message);
    }
}
```